**When not to extract the release archive again**

A fix made to the new release's `docker-compose.yml` is wiped out if the archive is extracted a second time. In a Docker Compose upgrade of self-hosted Claude Managed Agents, this is why some failures call for a partial retry. Follow the error's instructions, leave database and volume names out of the old `.env` unless the error requests them, and from the old Compose directory repeat just the name-recording script and the copy. This applies when the failed command was `keep-names.sh` or `cp`.